Legacy Zero Data Retention (ZDR) together with a Business Associate Agreement (BAA) with Anthropic changes where a company uses Enterprise Frontier Safeguards (EFS, in beta). With both in place, EFS belongs in a new organization. The company should not confirm that its current organization is free of protected health information (PHI). That warning covers both channels: the Verification Portal, Anthropic's site for applying to programs, and the account team.